Workplace requests often rely on nicknames, acronyms, shorthand and internal language that only a colleague would recognize. Helping Claude read such requests as a colleague would is the job of a two-tier memory system that Anthropic publishes on GitHub. It is found in the anthropics/knowledge-work-plugins repository, inside the productivity plugin, at the path `productivity/skills/memory-management/SKILL.md`, and its name is the memory-management skill.